**My understanding is that an incognito chat in Claude Desktop on 3P is hidden from absolutely everyone. Is that accurate, and is it on out of the box?**

Neither is quite right. Incognito chats are off unless an administrator sets the boolean managed-configuration key `incognitoChatsEnabled` ("Allow incognito chats", since version 20.10192.0) to `true`.

Once allowed, an incognito chat stays out of the user's history, memory, and search. The organization's telemetry collector gets nothing of it, and a chat on the user's computer leaves the organization no record. The model provider is the exception: it gets what any chat sends, and that includes incognito chats.